A device company's clinical lead measures success as yes or no: each patient either responds to treatment or doesn't. He expects 60% success under standard care and 75% with the device, and he wants an enrollment figure. The clinical-trial-protocol skill in Anthropic's anthropics/healthcare repository calls this a binary endpoint, meaning a proportion or response rate. It runs its calculator with two proportions:

```bash
python scripts/sample_size_calculator.py \
  --type binary \
  --p1 0.60 \
  --p2 0.75 \
  --alpha 0.05 \
  --power 0.80 \
  --dropout 0.15 \
  --design superiority \
  --output waypoints/02_sample_size_calculation.json
```

The order matters: `--p1` is the control group proportion and `--p2` is the treatment group proportion, each given from 0 to 1. `--design` is `superiority` or `noninferiority`, and `--alpha`, `--power` and `--dropout` carry the user's values or the defaults.